**Troubleshooting Claude Code: a rule or file is missing after compaction**

**Symptom.** Earlier in a Claude Code session, a rule such as `api-conventions.md` was in context while Claude worked on API files. After compaction, which summarizes the conversation history to fit the context window, the rule's wording is gone.

**Cause.** Check whether the rule has `paths:` frontmatter. Such a path-scoped rule enters context during the work, loading automatically alongside the files it matches. It arrives in the same stretch of the session as file reads and the output of PostToolUse hooks, like a Prettier hook that fires after each edit. Because the rule sits in the conversation history, compaction can summarize it away, and Claude Code brings it back only on demand. A subdirectory's CLAUDE.md and its `.claude/rules/` files follow the same pattern.

**Fix.** There are two ways to make the rule last across compaction:

- Place it in the project-root `.claude/rules/` directory with no `paths:` frontmatter.
- Move its text into the project-root CLAUDE.md.

**Related symptom.** After compaction you see the label `Referenced file` with the name of a file Claude had been editing.

**Meaning.** Claude holds only that file's path, without its contents. On Claude Code v2.1.345 or later, compaction passes along the paths of at most five of the most recently modified files that Claude read or edited, which lets Claude read them again.